Carvana, the online car retailer, built two Slack-based AI bots internally before it adopted Claude Tag. The first was a homegrown agent loop: an API call wired to a few tools, sometimes looping back for a second pass. The second, built about a year before Anthropic's case study of Carvana, was the Claude Agent SDK wrapped in a Slack app. The case study says both shipped and both did the job. Carvana's motive was to have AI inside Slack, where entire teams could watch it work and jump in.